**Q: I'm new to this. After a long planning chat with Claude I end up with a wall of text. Is there a way with Jetpost to make it something tidy that my colleagues can look at?**

There is. The Jetpost plugin for Claude, which its marketplace listing calls a shared inbox for you, your team and your AI, can turn a conversation into a formatted doc. The listing says that the doc can have tables, checklists and collapsible sections. Once it exists, you have two listed ways to bring colleagues in: share the doc with a link, or invite people to comment on it.